**Why a tool's first result is cited with index 1**

A developer's knowledge base tool returns one result, yet the citation shows position 1 instead of 0. The explanation lies earlier in the request: a pre-fetched `search_result` block in the opening user message already took position 0. The Claude Messages API numbers these blocks in a single 0-based sequence covering all messages and tool results, following the order in which they appear. To resolve a citation, gather every `search_result` block of the request into one ordered list and look it up with the `search_result_location` field `search_result_index`.